**Study guide: what to read before building on Claude Platform OAuth**

A developer who knows six RFCs will recognize most of Claude Platform OAuth. The service is prerelease software in beta, and its endpoints, parameters, and behavior can change. Read the standards in this order.

1. **RFC 6749, OAuth 2.0.** Concentrate on three areas that the platform uses: the authorization code flow, the token endpoint, and error responses.
2. **RFC 7636, PKCE.** Learn the `S256` method. Claude Platform OAuth demands PKCE with `S256` on each authorization request, without exception.
3. **RFC 9207, authorization server issuer identification.** It accounts for the `iss` parameter, which arrives on every redirect to your app. Error redirects carry it alongside `error`, `error_description`, and `state`.
4. **RFC 9126, pushed authorization requests.** Apps that use Linked billing are required to send them.
5. **RFC 7523, JWT client authentication.** `auth.claude.com` uses a variation of `private_key_jwt` in which your identity provider, not your app, issues and signs the assertion.
6. **RFC 7009, token revocation.** It underlies the endpoint at `https://auth.claude.com/v1/oauth/revoke`.

Some vocabulary belongs to the platform itself. A *connection* is the record of a link to your app. The phrase *connection's OAuth tokens* covers two credentials: the access token that `auth.claude.com` returns for the connection, and the refresh token that it returns with `offline_access`. The redirect error `user_profile_already_linked` also falls outside RFC 6749.

*Check yourself.* Which of the two tokens is tied to `offline_access`? The refresh token. Which requirement is broader, PKCE or pushed requests? PKCE, since it covers every authorization request, while the pushed request requirement is stated for Linked billing.